Ingrid, a desktop engineer at a bicycle retailer, is mapping what a laptop holds after an employee signs in to Claude in Word with Google. She can't tell where the resulting credentials are stored or who receives them.

In the Claude for Microsoft 365 add-ins, the add-in exchanges the OAuth authorization code from Google sign-in for Vertex AI or from MCP (Model Context Protocol) connector authorization. The resulting access and refresh tokens are held in browser storage inside the Office add-in sandbox.

Each token has a limited audience. The access token is presented only to the inference endpoint or MCP server that it was issued for. The refresh token is presented only to the OAuth token endpoint. Each of those endpoints appears in the add-in's network allowlist. Neither token ever reaches `pivot.claude.ai`, even though that domain serves the add-in's interface and the sign-in callback page, so Ingrid's map has no token arrow pointing there.